Kenji, a neuroscientist, showed Claude his corrected version of a paper summary, and Claude replied with a list of ways to improve the instructions that produced it. The list is only a proposal so far. Those instructions are a skill, which Claude opens when a job matches it, and Kenji needs to ask for the edits. In the same chat he sends:

```
Make those changes to the skill. Then show me the instructions.
```

He then reads the instructions again and tells Claude about anything he would still make better. It may turn out that Claude can't change the skill itself. If so, Kenji asks Claude for a step-by-step guide and follows it to make the changes.